Code execution charges on the Claude API follow two rules. When the code execution tool, which runs Claude's code in a sandboxed container, is used with the web search or web fetch tools, it is free. In every other case an organization receives 1,550 free hours each month, and usage past that allowance is billed at $0.05 per hour. The allowance is counted per organization.